A prompt cache read on Claude Platform is priced as a share of the model's base input price, and the share depends on the model. It is 2.5% on Claude Fable 5.2, Claude Mythos 5.2, Claude Fable 5.1, and Claude Mythos 5.1. It is 5% on Claude Opus 5.6, Claude Opus 5.5, Claude Sonnet 5.6, and Claude Sonnet 5.5. Other models, such as Claude Mythos 5, charge 10%.